**AWS 403s that last about five minutes on a Claude Tag connection**

An AWS role has the permission it needs, yet Claude's calls through a Claude Tag federated connection come back as 403. If AWS continues to respond that way, Claude signs in to the role again within roughly five minutes, and AWS denies the requests until that happens. This is what follows when the role's sessions have been revoked, so check for revoked AWS sessions when you see it.